**Briefing: reviewing an edited `policy.yaml` in the OpenShell quickstart**

*Subject.* The NVIDIA OpenShell quickstart in anthropics/claude-quickstarts hosts Claude Managed Agents tool calls in sandboxes confined by `policy.yaml`. A reviewer of a teammate's edit should check the following points.

*Which documentation applies.* The quickstart is tested on OpenShell 0.1.2, whereas the `latest` pages at docs.nvidia.com track the newest release. When the two disagree, go by the tagged version: `docs/how-it-works/policies` at `v0.1.2` in the NVIDIA/OpenShell repository. Read the relevant page before writing a field.

*Filesystem entries.* Any path the agent needs belongs in `read_only` or `read_write`. Confirm that `/dev/ptmx` and `/dev/pts` are still writable. If they are not, every bash call the agent makes will fail.

*Placeholders.* `SESSION_ID` and `ENVIRONMENT_ID` should appear unchanged, since the script `on-work.sh` substitutes the real values per session. Reject a wildcard in either position. OpenShell compares a request's method and path and does not look at credentials, so the wildcard would expose the same routes on any other session the sandbox held a credential for.

*What a sandbox really has.* The file alone does not show this, because a network rule can be added to a single sandbox with `openshell policy update`. Ask OpenShell on the host, with the sandbox's name in `$sandbox`:

| Question | Command |
|---|---|
| What policy is on this sandbox now? | `openshell sandbox get "$sandbox" --policy-only` |
| What revisions has it had, and did each load? | `openshell policy list "$sandbox"` |
| Which policy subcommands exist? | `openshell policy --help` (set, update, get, list, delete) |